Duplicate removal already happens in the review tooling of a library-lending platform: a later stage merges repeated comments before anyone reads them. The first stage, which runs Claude Sonnet 5, still carries the line "only mention what you are confident about."

Moving confidence filtering out of the finding step often helps. When a harness, the system around the model, has a separate verification, deduplication or ranking stage, the prompt should tell Claude Sonnet 5 explicitly that its job while finding is coverage rather than filtering. The recommended language begins:

```text
Report every issue you find, including ones you are uncertain about or consider low-severity. Do not filter for importance or confidence at this stage - a separate verification step will do that.
```

The platform's smaller repositories have no later stage at all. The same prompt can be used there too, because it does not require an actual second step.